**Q: I've seen that the Adspirer plugin has tools like `google_ads` and `meta_ads`. What else is in its tool list?**

Besides its eight platform-named tools, the Adspirer plugin on the Claude marketplace lists ten more:

```
audit_conversion_tracking
get_campaign_performance
get_meta_campaign_performance
monitoring_and_reporting
get_connections_status
get_usage_status
get_tool_schema
search_tools
start_here
switch_primary_account
```

Five of these begin with `get_`: `get_campaign_performance`, `get_meta_campaign_performance`, `get_connections_status`, `get_usage_status` and `get_tool_schema`. The other five are `audit_conversion_tracking`, `monitoring_and_reporting`, `search_tools`, `start_here` and `switch_primary_account`. Together with the platform-named tools, such as `google_ads` and `meta_ads`, they make up the eighteen tools that Adspirer's listing shows.